A market analyst's research agent runs for so many turns that the conversation outgrows the context window. Her engineer wants the Claude API to keep that context from compounding.

Compaction fits here, since it is most effective in conversations that outgrow the window. It is a beta feature, so the Python SDK call goes through `client.beta.messages.create`. The Claude Cookbook cost-optimization guide (August 9, 2026) enabled it with two beta names and one edit. Below, `SONNET` is a variable that holds the Sonnet model ID, and `messages` is the conversation so far.

```python
r = client.beta.messages.create(
    model=SONNET,
    max_tokens=4096,
    messages=messages,
    betas=["context-management-2025-06-27", "compact-2026-01-12"],
    context_management={"edits": [{"type": "compact_20260112"}]},
)
```

The trigger has a 50K floor. In a loop that stays smaller, such as the guide's roughly 15K agent, the edit arms but never fires.